**Am I right that success metrics for a life sciences AI pilot should be fixed before launch? Which categories does Anthropic list?**

Yes, Anthropic's "Enterprise AI Transformation Guide for Life Sciences" advises setting concrete success metrics before launching any pilot, and it adds that stakeholders should understand and accept them. The metrics typically span five dimensions. Adoption tracks how many people use the tools and how often. Efficiency documents time saved and productivity gains. Quality confirms that outputs meet your standards. Scientific and regulatory impact follows outcomes such as faster discovery timelines and higher-quality submissions. Satisfaction captures the user experience.